**The sample uses Okta, but the company runs on Microsoft logins**

An IT administrator named Declan wants staff to reach Claude Code through Claude apps gateway, a private HTTPS endpoint that signs people in through the company's identity provider. The AWS example he is adapting is written for Okta. His staff sign in with Microsoft Entra ID, and he expects to rewrite the whole file.

He can leave most of it alone. In the example `gateway.yaml`, `oidc` is the only Okta-specific block. Switching to Entra ID takes three edits there: point `issuer` at the tenant's v2.0 address, delete the `userinfo_fallback` key, and drop `groups` from `scopes`. The two changed lines become:

```yaml
oidc:
  issuer: https://login.microsoftonline.com/<tenant-id>/v2.0
  scopes: [openid, profile, email, offline_access]
```

The `listen`, `session`, `store` and `upstreams` blocks need no identity-provider changes. The file is a working example for customer-managed infrastructure rather than a supported production deployment.